qpdf's `--pages` option appears twice in the page manipulation examples of the pdf skill's REFERENCE.md in Anthropic's anthropics/skills repository. The first command extracts a complex range, `1,3-5,8,10-end`, from `input.pdf` into `extracted.pdf`. The second begins with `--empty` and merges chosen pages from three files, `doc1.pdf`, `doc2.pdf` and `doc3.pdf`, into `combined.pdf`. Both place `--` before the output file name.

```bash
qpdf input.pdf --pages input.pdf 1,3-5,8,10-end -- extracted.pdf
qpdf --empty --pages doc1.pdf 1-3 doc2.pdf 5-7 doc3.pdf 2,4 -- combined.pdf
```